Data from an agent's work in Claude Managed Agents, a beta product, is retained: sessions hold state, and their transcripts last until you delete them. The product's eligibility status for zero data retention (ZDR) is "not eligible." Exactly one arrangement falls outside that status. It needs self-hosting together with the Legacy form of ZDR, and it is described as self-hosted Managed Agents under Legacy ZDR.